Staging works, production does not. A dental-supply wholesaler deploys a Go service that answers product questions with the Claude API, and every production call fails immediately. The developer suspects an outage, but the unwrapped error tells a different story:

```go
var apierr *anthropic.Error
if errors.As(err, &apierr) {
    switch apierr.StatusCode {
    case 404:
        // bad model ID / resource
    }
}
```

`*anthropic.Error` is what the Claude API Go SDK returns for any non-2xx response, and here `StatusCode` is 404. That value points to a bad model ID or a bad resource. The API's name for it is `not_found_error`, and its common causes are an unknown endpoint or a model that is not found or not available to the organization. A 404 is not retryable, so the next step is comparing the model ID and organization used in each environment.